**Plugin name clashes with an organization's MCP server in Claude Code**

Giving your plugin the same name as one of your organization's MCP servers or plugins can stop a Claude Code mod from registering a tool. The repair has two parts: choose a new plugin name, and change the hooks that still match the tool's previous full name. Should that not clear it, an administrator can check whether `managed-mcp.json` is readable and valid. The built-in guard reports the refusal through the error that `$.tool.register` throws, which includes `would be named as a tool of one of the organization's servers`.